A generated-artifact eval scores something that the tuned prompt builds, such as a memory store, a retrieval index or a synthesized corpus, by running reads against it. Because the generation step is stochastic, identical prompts can yield builds that score differently, which is called build variance. When hill-climbing a Claude-powered app (iterating on changes against a fixed eval) with this kind of setup, measure that variance before round 1: leave the prompt unchanged, rebuild the baseline artifact two or three times, and score every build in the same way.